As a pattern, programmatic tool calling means that Claude writes code which calls your tools, instead of making a model round trip for each call. Anthropic's hosting is only one place it can live. The Claude API offers Anthropic-managed execution, which needs the code execution tool at version `code_execution_20260120` or later and a supported model. Developers can also build the pattern on their own infrastructure in two ways: client-side direct execution, where the application runs Claude's code locally, and self-managed sandboxed execution, where the code runs in a restricted container that the developer operates.